For her thesis, Mei attaches a whole stack of long academic books as PDFs and asks Claude for a comparison with citations. The request is refused with HTTP 400, although each file opens normally on her computer.

The Claude API's Messages API (`POST /v1/messages`) reports `document_text_limit_exceeded` in `error.details.error_code`. The code has two possible triggers. Either the request's PDFs hold too much text, or its cited documents and web search results could be split into too many sentences.

The files need not be broken; corrupt content has its own code, `media_processing_failed`. The problem here is volume, and the fix is to send less text. Mei can include only the chapters that she wants compared, or divide the books over several requests.